Most questions to a car-repair estimator are settled by Claude Haiku 5.5 or Claude Sonnet 5.5. Stubborn engine faults get escalated, and the developer picked Claude Fable 5.1 as the target, expecting it to continue the diagnosis reasoned out so far.

That target drops the reasoning. Fable 5.1 and Claude Mythos 5.1 can't read thinking blocks (earlier reasoning sent back to the Claude API) from Haiku 5.5 or Sonnet 5.5. The API omits them without an error, so nothing visibly fails.

Five escalation targets keep blocks from both models: Claude Sonnet 5.6, Claude Opus 5.5, Claude Opus 5.6, Claude Fable 5.2, and Claude Mythos 5.2. A step from Haiku 5.5 to Sonnet 5.5 also keeps the reasoning, while the step back doesn't, because Haiku 5.5 can't read Sonnet 5.5's blocks. To escalate, change the model ID and resend the whole conversation.